**When a user types free text instead of picking answers (TypeScript Agent SDK)**

Sometimes the `AskUserQuestion` tool presents structured questions and the user writes a reply in their own words rather than answering them. In that case Claude is not given the list of answers per question. It gets the text "The user responded: …" instead. The field that carries such a freeform reply in the TypeScript Agent SDK is `response` on `AskUserQuestionOutput`, so code can test for it first.

```typescript
import type { AskUserQuestionOutput } from "@anthropic-ai/claude-agent-sdk/sdk-tools";

function reply(out: AskUserQuestionOutput) {
  return out.response !== undefined ? out.response : out.answers;
}
```